A diagramming tool plans to make a Claude account its only way in. During testing, one colleague, whose Claude access comes entirely through an employer, never gets through the approval step, however often they try.

Some people can't approve any request for signing in with Claude, a Beta Service. One example is a person who belongs only to Claude Enterprise organizations, where one of those organizations has verified the person's email domain. If the colleague matches both conditions, they can't approve the tool's request or any other sign-in request.

The error `access_denied` on the redirect covers people who can't approve as well as people who decline. When the diagramming tool receives it, the tool should say that the sign-in didn't complete and offer another way to log in, which means keeping a second login method.